**Q: Not really a course person. What should I read about building agents and prompting with Claude?**

Alongside its courses, Claude Academy's Claude Platform page links to reading for builders. Five articles are on www.anthropic.com: "Building effective agents", "Writing effective tools for agents", "Effective context engineering for AI agents", "How we built our multi-agent research system", and "Contextual retrieval". For prompting, the page points to the "Prompt engineering overview", which is hosted on platform.claude.com. All six links appear in the "Learn more" list at academy.claude.com/products/platform.